`match` is the object in a Claude Tag domain entry that decides which requests the entry allows or blocks. It has four fields. `hosts` is required for allow and block entries alike, and takes values such as `example.com`, or `*.example.com` for its subdomains. `methods` lists HTTP methods, `ports` lists port numbers, and `path_patterns` lists regular expressions for the path, such as `^/docs/`. Domain entries are sent through the Claude Tag API, a beta available on the Claude Enterprise plan.

```json
{"match": {"hosts": ["*.example.com"]}, "action": {"type": "allow"}}
```